`ANTHROPIC_GOOGLE_CLOUD_PROJECT` and `ANTHROPIC_GOOGLE_CLOUD_WORKSPACE_ID` give the `ant` CLI the project ID and workspace ID for Claude Models on Google Cloud (Anthropic managed). The equivalent flags are `--google-cloud-project` and `--google-cloud-workspace-id`. To confirm that the CLI uses these settings, run `ant auth status` and look for `(active)` on the `Google Cloud` row. Values that were set with flags must be passed to `ant auth status` with the same flags.